# Which List Message Batches request fits your platform?

Listing Message Batches ends in the same path, `/v1/messages/batches`, on three platforms, but the host, the authentication and the way the workspace is named differ. The endpoint accepts two optional string headers, `anthropic-version` and `anthropic-workspace-id`. All three requests below send the first, and only the AWS request sends the second.

**If you call the Claude API directly,** use `api.anthropic.com` and pass your API key as a bearer token:

```bash
curl https://api.anthropic.com/v1/messages/batches \
    -H 'anthropic-version: 2026-10-21' \
    -H "Authorization: Bearer $ANTHROPIC_API_KEY"
```

**If you use Claude Platform on AWS,** the host includes your AWS region. Sign the request with AWS SigV4 using your AWS credentials and session token, and name the workspace in a header:

```bash
curl https://aws-external-anthropic.$AWS_REGION.api.aws/v1/messages/batches \
    -H 'anthropic-version: 2026-10-21' \
    --aws-sigv4 "aws:amz:$AWS_REGION:aws-external-anthropic" \
    --user "$AWS_ACCESS_KEY_ID:$AWS_SECRET_ACCESS_KEY" \
    -H "x-amz-security-token: $AWS_SESSION_TOKEN" \
    -H "anthropic-workspace-id: $ANTHROPIC_AWS_WORKSPACE_ID"
```

**If you use Google Cloud (Anthropic managed),** the project and the workspace ID belong in the URL, and the bearer token is an access token printed by gcloud:

```bash
curl https://claude.googleapis.com/v1/projects/$ANTHROPIC_GOOGLE_CLOUD_PROJECT/locations/global/workspaces/$ANTHROPIC_GOOGLE_CLOUD_WORKSPACE_ID/invoke/v1/messages/batches \
    -H 'anthropic-version: 2026-10-21' \
    -H "Authorization: Bearer $(gcloud auth application-default print-access-token)"
```

| Platform | Credential | Workspace in the example request |
|---|---|---|
| Claude API | API key as bearer token | Not named |
| Claude Platform on AWS | AWS SigV4 signature | `anthropic-workspace-id` header |
| Google Cloud (Anthropic managed) | gcloud access token | URL path |